Tier 3 of the Claude Agent SDK hosting cookbook is the Kubernetes tier, subtitled "pod-per-session". It lives in the anthropics/claude-cookbooks repository under `claude_agent_sdk/hosting/kubernetes`. This tier runs the cookbook's research agent on a Kubernetes cluster and gives every session an isolated pod of its own. Network-level controls restrict those agent pods so that the only destination they can reach is the Anthropic API.